Threads started by hand and kept in a plain list have left a music streaming team unable to tell which finished job belongs to which of Claude's requests. Their Python agent uses async tools on the Claude Messages API, where slow tools run in the background and report later. Each final `tool_result` has to name the original `tool_use_id`, so that ID makes a natural dictionary key. The loop submits work to a `concurrent.futures.ThreadPoolExecutor` and files each future under its call's ID:

```python
from concurrent import futures

executor = futures.ThreadPoolExecutor()
running: dict[str, futures.Future[str]] = {}

# when Claude calls run_tests:
running[tool_use_id] = executor.submit(run_tests, package)
```

Here `run_tests` is the slow function and `package` is its input. The `running` dict now lists the calls in progress, each matched to its future.